**Programmatic tool calling: testing on a traffic sample**

Programmatic tool calling lets Claude invoke tools from code on the Claude API (code execution `code_execution_20260120` or later), and its benefit depends on workload shape. A tool is opened to it by listing a code execution tool version in `allowed_callers`. When the benefit is unclear, take a representative sample of traffic, run it with and without `allowed_callers`, and compare billed input tokens before enabling the feature broadly.